Fatima, a support engineer at a software company, is adding a panel to an internal dashboard. For any one piece of work on the Claude API, the panel should show the separate strands inside it, open one of them, and let a colleague shelve it.

The Claude API beta calls these session threads, and their paths are nested under the session that they belong to:

```
GET  /v1/sessions/{session_id}/threads                       List Session Threads
GET  /v1/sessions/{session_id}/threads/{thread_id}           Get Session Thread
POST /v1/sessions/{session_id}/threads/{thread_id}/archive   Archive Session Thread
```

Listing needs only `{session_id}`, the session's ID. Getting or archiving one thread also needs `{thread_id}`, the ID of that thread. Fatima wires the panel's overview to the first request and its detail view to the second. The shelve button uses the third request, which is a `POST` to the thread's `/archive` subpath rather than a `GET`.